# How to bulk-create Zoom meetings without hitting the per-user limit

Zoom allows each user 100 meeting or webinar creates and updates per day, resetting at 00:00 UTC, according to the rate-limiting guide in the rest-api skill of the partner-built Zoom plugin (Anthropic's knowledge-work-plugins repository). When meeting creation fails at 100 a day, the guide attributes it to this per-user limit and recommends spreading the work across hosts.

1. List several host users.
2. Choose the next host in round-robin order, using the remainder of an increasing index.
3. Create the meeting under that host.
4. Wait 100 ms before the next request to prevent a per-second burst.

```javascript
// Avoid hitting the 100/day per-user limit
const hosts = ['host1@co.com', 'host2@co.com', 'host3@co.com'];
let hostIndex = 0;

for (const meeting of meetingsToCreate) {
  const host = hosts[hostIndex % hosts.length];
  await zoom.request('POST', `/users/${host}/meetings`, meeting);
  hostIndex++;
  await sleep(100); // Prevent per-second burst
}
```

With three hosts, the fourth meeting returns to `host1@co.com`. The `sleep` helper resolves a promise after the given number of milliseconds.

Two other gotchas from the guide concern bulk jobs. Concurrent DELETE requests on the same user produce errors, so they should be serialized. Requests in Zoom's Heavy and Resource-Intensive categories count against one shared daily quota, which explains a daily limit that is reached sooner than expected.

Distributing bulk creates is one of five best practices in the guide. The others are caching GET responses, replacing polling with webhooks, using paginated list endpoints, and using QSS (a push-based feed) for quality data.